**How long Claude waits for a command in a cloud session**

Two minutes is the standard wait for a foreground command in a Claude Code cloud session on an Anthropic-hosted environment, and 10 minutes is the most Claude can request unless the timeouts are raised. The cloud environment contributes neither number, as it defines no command timeout. Both come from the defaults of the Bash tool, which Claude uses to run commands.